While reviewing a colleague's pull request, Ingrid notices that the identifiers passed to the tools are typed by a language model. She wonders what happens if the model supplies a strange string that ends up inside a web address.

The Managed Agents MCP server (TypeScript), a quickstart in anthropics/claude-quickstarts that wraps the Claude Managed Agents Sessions API, handles this before any request leaves. Every ID is matched against one of these patterns before it reaches the API:

```
agent_…
sesn_…
sevt_…
```

As a result, a model-supplied string never becomes a URL path segment unchecked. This layer is independent of `ALLOWED_AGENT_IDS`, the optional allowlist that limits which agents are reachable, so the pattern match applies whether or not Ingrid's team has configured that list. The allowlist decides which agents may be used, while the pattern match checks the shape of each ID.